**Refresh-lock error with no other Claude Code process open**

You may close every other Claude Code window and process and still be told that another Claude Code process is refreshing your login. A process can exit mid-refresh and leave behind the shared refresh lock used for renewing a saved claude.ai login. In that situation, use a fresh sign-in, since signing in again isn't held up by the lock. The command to run at the Claude Code prompt is `/login`.